**What is blocking my credential's host in Claude Tag?**

*So I was adding a billing API credential to our support team's bundle and got `credential_host_restricted` back. I never restricted anything in this bundle myself! Should I just hunt down the block and delete it?*

Not right away. That code from the Claude Tag API (beta, for organizations on a Claude Enterprise plan) says that one of your bundles blocks a host you listed for the credential.

You have two options. Drop that host from the credential, or find out why it's blocked before you change the entry that blocks it. To see a bundle's domain entries, which allow or block hosts, call `GET /bundles/{bundle_id}/domains`. Keep in mind that some entries can be changed only in claude.ai, so the API may not be able to make that edit.